**Giving a friend a trial of Claude Code**

*Question:* A coworker told me there's a way to hand out a free week of Claude Code to people I know. I'd love to get my study buddy set up, but I scrolled through the slash menu and saw nothing like it. Am I missing something?

*Answer:* Your coworker means `/passes`, the Claude Code command for sharing a free week of Claude Code with friends. It doesn't show up for everyone: the command is visible only when your account is eligible. Type `/` followed by the first letters, such as `/pas`, to filter the menu. If your account isn't eligible, `/passes` will not be listed.